**Checklist: your first day in unified Claude after using Cowork**

Once your account has the unified Claude experience, chat and Claude Cowork share one conversation. Cowork's features are available from any conversation, apart from the unified experience's limits, such as no branching and no **Add from GitHub**. Your connectors, skills, artifacts, and files carry over. These steps locate the rest.

1. **Find your tasks.** Open **Recents** (claude.ai/chats), which lists chats and Cowork tasks together. Cowork tasks open as they did before, so you can continue them.
2. **On Enterprise plans, look for read-only tasks.** A task that ran on your computer needs the **Cowork** setting on for your role and for your organization. If your admin turns it off for either one, the task opens read-only.
3. **Review your instructions.** Go to **Settings > Your Claude** and open **Instructions for Claude**, which holds preferences for every conversation. Cowork's **Global instructions** are part of this setting, so confirm that the text is what you want.
4. **Locate your files in Claude Desktop.** The folder that Cowork saved its work to is still there, shown as **Storage folder** in **Settings**. Folders you gave Cowork access to appear under **Trusted folders**.
5. **Open your projects.** Projects work in every conversation. When a project moves from your computer to your Claude account, a copy of its memory moves with it, provided that memory is on.

The model picker and the Code tab need no searching, since both are where they were before.